Catching mistakes before colleagues see them is the reason to make yourself the first recipient of a new automation. When Claude produces something that goes out to other people, such as a briefing for sales reps, the early runs should come to the person who built it. This advice is from Adam Ward, a field marketer on Anthropic's marketing team, who included it among his Claude Code tips in an August 24, 2026 article about his personalized weekly updates.